**Which of Claude's recurring jobs stop when a person is removed?**

Removing someone from your Claude organization switches off some of the standing work they created in Slack but not all of it, and the deciding factor is where the work was set up. Jobs created in a channel carry on. Jobs the person created privately, in a one-to-one direct message with Claude, are tied to that individual's account and get turned off at removal. In Claude Tag terms, these are the person's direct message routines.